Enterprise Frontier Safeguards (EFS) is a Claude Platform offering that is currently in beta. Its use is governed by the agreement a customer has with Anthropic, for example the Internal use only terms, the Commercial Terms of Service, and the Service Specific Terms. With EFS, a workspace can use customer-owned storage, meaning a bucket that belongs to the customer. That bucket can be hosted in Amazon S3 or in Google Cloud Storage.